**Q: I'm converting a plate reader export to Allotrope format. Which fields do my Well, Sample Type and Plate ID columns map to?**

Well becomes `location_identifier`, Sample Type becomes `sample_role_type`, and Plate ID becomes `container_identifier`. These mappings come from the field classification guide in the instrument-data-to-allotrope skill, part of the Bio-Research plugin in the anthropics/knowledge-work-plugins repository. The guide's full plate reader table for the Allotrope Simple Model (ASM) is:

| Instrument field | ASM field |
|---|---|
| Well | `location_identifier` |
| Sample Type | `sample_role_type` |
| Absorbance/OD | `absorbance` |
| Fluorescence | `fluorescence` |
| Plate ID | `container_identifier` |

The guide notes that its mappings are derived from the Benchling allotropy library and that the parser source code for your specific instrument is the authoritative reference.